The Go LSP (gopls) plugin gives Claude Code four kinds of help with Go projects: intelligent code navigation, real-time diagnostics, code completion and automated refactoring. It is built on gopls, the official Go language server, which the plugin integrates into Claude Code for Go development.